A "blind spot pass" is a pattern from "A field guide to Claude Fable 5" (July 6, 2026) in which the user asks Claude to find and explain their unknown unknowns, the things they haven't considered at all. It suits the start of unfamiliar work, such as writing a feature in a new part of the codebase or iterating on a design. The author likes to use the literal words "blind spot pass" and "unknown unknowns" in the prompt, and says context on who you are and what you know is usually important.